# Error reference: three refusals in Linked billing

Linked billing is a beta feature of Claude Platform OAuth. An app owner sends Claude API requests and bills them to a *user profile*, a record tied to a customer's linked Claude organization. These errors point to different parties.

## `linked_billing_required`

This error concerns organizations that Anthropic has limited to billing customers, a restriction set on some organizations that pass Claude API access on. All their model requests must bill a linked user profile. Look for one of these causes:

- **No profile is billed.** `bill_to` is `self`, or the body lacks `billing_policy`. A limited organization can't pay for requests itself.
- **The profile has the wrong access type.** Its `access_type` is `application`, and only `passthrough` profiles are billable under the limit.
- **The profile links back to the app's owner.** That arrangement is allowed only while the app's status is **Testing**.

The same limit rules out features that can't bill a customer, such as Message Batches and Claude Managed Agents.

## `linked_organization_spend_limit_reached`

Here the problem is with the organization being billed. A 402 can mean that nothing on its account can pay. The response leaves open whether the cause was absent credit or a spend limit, despite the error's name.

## `enforced_spend_limit_reached`

The app owner's organization has reached the monthly spend cap of its usage tier. Customer-billed usage isn't counted against that cap, yet once the cap is reached, the API rejects those requests along with all the organization's others.